A web tool that is present yet never succeeds for one roster agent points to a possible filter mismatch in a multiagent Claude Managed Agents session. Compare the `allowed_domains` of that agent, of the agents that called it, and of the coordinator. When they share no host, the tool is not removed. Its description tells the model about the condition, and every call fails. Making each roster allow-list a subset of the coordinator's avoids the problem, which shows up as `url_not_allowed`.